**Connecting agent work to the request that caused it**

Site reliability engineer Dana is investigating slow checkout requests. Her tracing dashboard follows each request through several services, but the work done by the embedded agent appears as a separate, unattached trace. She has been matching the two by timestamp.

Version 0.2.113 of the Claude Agent SDK for TypeScript added OpenTelemetry trace context propagation. OpenTelemetry is a standard for recording spans, the timed units of work that make up a distributed trace. With this release, the caller's active trace context was forwarded to the Claude Code CLI subprocess that the SDK spawns. Spans then parent under the caller's distributed trace.

Dana's team needs version 0.2.113 or later, and the service should call the SDK while the request's trace context is active, since the active context is the one forwarded.